**Picked our bucket, hit Save in the Claude Console, but "Case review by" doesn't say "My organization." Stuck?**

Maybe not. Saving a workspace with a customer-owned bucket under Enterprise Frontier Safeguards (EFS, beta) turns Anthropic Human Review off, and that change can take up to 2 hours. The check for a working save is that **Case review by** reads **My organization** in the workspace's side panel on the Workspaces page.

If it doesn't, open the workspace on the Data retention page and click **Save** again, even though you've changed nothing. When you can't save again, or the field still doesn't read **My organization**, contact your Anthropic account team before you send real traffic to that workspace.